Attach requests for Claude Tag Bundles, the named sets of access for Claude in Slack, have two behaviors to know. After a request attaches a Bundle to a channel or a workspace, Claude Tag tells the sessions running there that their access changed. Attaching the same Bundle again in the same place returns the existing Bundle target, the object that represents that attachment. Both apply to the Claude Tag API, which is in beta and available to Claude Enterprise organizations only.